A vineyard-tour booking site is merging into a larger company, has never run a check on its access history, and may turn the feature off during the move. None of that puts the record at risk. Anthropic maintains the Access Transparency transparency log (beta), an append-only signed record of those events, whether or not anyone verifies it, so verification is a check you choose to perform. If the team hands an auditor a sample of events, the auditor can verify them with the same steps using an API key with the Activity Feed scope. Ending Access Transparency deletes nothing, and the log remains readable and verifiable through the same endpoints. Enabling it again resumes that same log, and consistency proofs, which show the log only grew, reach across the gap.